**Q: What does it take to become a WG Member in an MCP working group?**

Three requirements apply in a Model Context Protocol (MCP) working group, and also in any interest group that has adopted the WG Member tier. First, you need sustained participation over 3 months, with contributions of code, specification text, reviews or documentation. Second, an existing WG Member or a Lead has to nominate you. Third, the Leads, Core Maintainers and Lead Maintainers must raise no objection within 7 days.

All three are needed, so 3 months of reviews without a nomination does not grant the tier. In a working group, WG Members are the contributors counted for quorum in formal votes.